Priya runs IT for a logistics firm and has deployed a custom plugin that screens what employees add to Claude Code. She assumes it is active in every session and wants to tell her manager so.

That promise would be too strong. In Claude Code, a mod is a plugin that runs code inside Claude Code with the permissions of the user who installed it, and installed mods run on a worker thread. If that worker thread crashes three times, Claude Code can unload every mod that isn't built in. An organization's own policy mod is among them, so a session can run without it. The unloaded mods stay off until the user runs `/reload-plugins` or starts a new session.

Priya should report that her policy mod can be absent from a session after three crashes of the mod worker thread.